Rosa leads a platform team, and whenever something breaks she messages the on-call engineer a list of steps: open the app, pick this repository, paste this prompt. People mistype the repository name or skip a step.

A single link can carry those choices. When Rosa adds query parameters to `https://claude.ai/code/new`, the link opens the new Claude Code session page in the Claude mobile app for iOS or Android with fields already filled in. Five parameters exist: `q` (alias `prompt`) for the prompt, `repo` for the repository, `branch` for the branch, `mode` for the permission mode, and `model` for the model.

```text
https://claude.ai/code/new?repo=acme/web-gateway&branch=main&q=Check%20the%20logs
```

Values must be URL-encoded, and `branch` requires `repo`. On a phone without the app, the link opens in the browser, which ignores `branch`, `mode`, and `model`.